After turning one setting up, a mobile developer expected only a longer pause before the answer. He is puzzled to learn that the setting also affects how many files get opened and how many checks get run. The setting is the effort level in Claude Code, and Lydia Hallie's July 7, 2026 article on claude.com says it means more than "thinking time." It controls how much work Claude does on a request overall. How long the model thinks is one part. The other parts are how many files Claude reads, the tools it uses, how much it verifies, and how far it pushes through a multi-step task before checking in with the user. Raising it changes the whole amount of work done on his request, not only the reasoning that comes first.